Creating a Claude Code agent leaves a record in the organization's compliance activity feed in the Claude API. The record holds a URL-safe identifier unique within the organization (`slug`), the agent's display name as it stood at the moment of creation (`display_name`), and an ID of the form "cagt_01HX..." (`agent_id`). Such records have the type `ccr_agent_created`, so this request lists them:

```
GET /v1/compliance/activities?activity_types[]=ccr_agent_created
```